Where the course data needs to end up determines which Claude Academy tool to pick. A department dashboard built from your own team list, a learning management system that shows completions, or a process that recognizes badge earners needs records from Anthropic's courses on using Claude delivered programmatically. That is the work of the enrollments endpoint in the Admin API, offered to Claude Enterprise organizations that don't have HIPAA readiness enabled. Someone who just wants to look at the organization's report, writing no code, opens **Org reports** in Claude Academy.